**Q: Our approval rules aren't all about contract value. Some clauses go to the GC even on a tiny deal. Does the commercial-legal plugin only capture dollar thresholds?**

It captures more than that. The cold-start interview in Anthropic's claude-for-legal commercial-legal plugin has a question on automatic escalations: what triggers an escalation regardless of dollar value? The skill lists typical answers as unlimited liability, IP assignment to the counterparty, and anything on a "never accept" list from the playbook.

The same part of the interview asks about channel and timing. It asks how people escalate today, whether by Slack, email, a ticket or a standing meeting, and what turnaround is realistic, such as same day, 24 hours or end of week.